**Objects under `slab/` in our bucket are unreadable. Is something corrupted?**

*We turned on Enterprise Frontier Safeguards, I opened one of the new files, and I can't make out any text.*

That's expected. Those objects arrive in the bucket you selected under **Sealed Safety Data storage**. Sealed Safety Data consists of prompts, responses, and model reasoning, and Enterprise Frontier Safeguards (in beta on Claude Platform) stores it encrypted in Anthropic's format. Your team can't read it, even though the bucket belongs to you.

What your team can read are Transcripts and Safety Cases. Anthropic sends those to the location set under the workspace's other storage setting, **Safety Case and Transcript storage**. Select your bucket there if you want readable material delivered to it.